Before tackling higher-risk use cases, a financial organization's teams can learn from low-risk deployments what AI agents are capable of, what patterns their limitations follow and what integration requires. Technical staff also get practice fine-tuning prompts and monitoring systems. The suggested way in is an agent with a single straightforward job, such as automating document classification, monitoring compliance deadlines or flagging unusual transaction patterns. Anthropic gives this advice under the heading "Start simple, learn fast" in its October 30, 2025 article "Building AI agents for financial services."